Compaction in Claude Code happens automatically before the context window fills, near 400K tokens on most current models. Running out of context is therefore rare, and the old advice to treat the context window as your main constraint and manage it aggressively no longer applies. One habit does stay useful: running `/clear`, which starts the conversation over, between tasks. A focused context gets better answers and costs less.